An instructional coach redesigning a high school program wants students to leave with work they can show, and she is curious where makers of classroom AI think school is heading.

Adeel Khan, founder of MagicSchool, an AI copilot for educators and students that uses Claude, describes his vision in Anthropic's case study. He believes AI can help solve the "intractable problem" of teacher burnout. He also envisions a shift from traditional standardized experiences to project-based learning, asking, "What if we asked students to do things that were more tangible and relatable so they build a portfolio of real-world achievements in school?"

His team is building for a future where students can use AI to explore complex topics, create ambitious projects, and even produce professional-quality work while still in school. These are Khan's beliefs and goals for the future.